**Converting a single total into a time series**

A query that returned one total for a period needs more than a bucket size to become a chart. An explicit end is now compulsory, so add `ending_at` if the original relied on its default. The range may also need trimming: per-minute resolution is limited to 24 hours per request, against the general ceiling of 31 days. These requirements come with `time_bucket_width` in Claude Platform's Usage and Cost Analytics API (beta), and the shorter cap is tied to the value `1m`.